**Q: Can a Managed Agents vault send an MCP token with a custom auth scheme? I assumed `static_bearer` would at least let me pick the prefix.**

It won't. Claude Managed Agents has two vault credential types for MCP servers, `mcp_oauth` and `static_bearer`, and both present the token the same way:

```
Authorization: Bearer <token>
```

Neither type has a field for another scheme, so switching from `mcp_oauth` to `static_bearer` leaves the header format unchanged. Anthropic's Sentry triage quickstart, in the claude-quickstarts repository, lists this among its gotchas. It matters there because Sentry's hosted MCP server accepts org auth tokens only under a different scheme, `Sentry-Bearer`, which the vault cannot send.